**Q: My app updates the system prompt halfway through a chat, for example when the user picks a new tone. How should I do that on Claude Opus 5.6?**

Leave the original `system` prompt as it was and append a message with `role: "system"` carrying the new instructions, provided your platform supports these messages. Claude Opus 5.6 runs a prefix check on returned `thinking` blocks, verifying that the system prompt, tools, and messages before them haven't changed, and an edited prompt fails it with a 400 error by default. Appending also keeps your prompt cache hits.

Timing depends on your current model. Claude Opus 4.7, 4.6, 4.5, 4.1 and Claude Sonnet 5 don't support `role: "system"` messages, so Messages API code on those models makes this change at the moment it switches.